Over 20 languages are available for automatically generated image descriptions in a digital asset management system that serves multinational enterprise clients. The same system translates content too; in the words of CTO Olivier Grenet, "The translation tools provided through Claude automatically translate the caption and metadata into multiple languages." The system belongs to Wedia, and Anthropic's case study names this multilingual ability of Claude as a key factor for the company.